Writing tests for an existing spending dashboard, a QA engineer at a logistics firm needs a fake reply that looks like what Anthropic sends back when the dashboard asks for daily Claude API costs. The dashboard uses Get Cost Report, `GET /v1/organizations/cost_report`. A successful HTTP 200 response is a JSON object of type `BetaCostReport` with three top-level fields. `data` is an array of time buckets, oldest first. `has_more` is a boolean that tells whether more results exist. `next_page` is the pagination cursor, a string or `null` when `has_more` is false.

```json
{
  "data": [
    {
      "ending_at": "2025-08-02T00:00:00Z",
      "results": [],
      "starting_at": "2025-08-01T00:00:00Z"
    }
  ],
  "has_more": false,
  "next_page": null
}
```

This fixture represents one day without costs. The endpoint is part of the legacy Usage and Cost API; new integrations should call `GET /v1/organizations/analytics/cost`.